**Pull request: answer confirmation requests in the workflow follower**

*Component:* Python client for Claude Managed Agents (beta) sessions whose agent starts dynamic workflow runs.

**Problem.** A session sat idle with `requires_action` in the middle of a run. That is the only `session.status_idle` that a running run permits, and it is sent when no thread is working and one waits on our client. The waiting thread had a tool call paused for confirmation. This happens under `always_ask`, or under `auto` with no determination. Our loop answered only allowed custom tool calls, so the paused call would have waited indefinitely.

**Change.** One new branch inside `match event.type`, shown above the existing one. `call_tool` and `confirm_or_deny` are our own helpers.

```python
case "agent.tool_use" | "agent.mcp_tool_use" | "agent.custom_tool_use" if event.evaluated_permission == "ask":
    confirm_or_deny(session.id, event)  # asks the operator; denies when unattended
case "agent.custom_tool_use" if event.evaluated_permission == "allow":
    result = call_tool(event.name, event.input)
    try:
        client.beta.sessions.events.send(
            session.id,
            events=[{
                "type": "user.custom_tool_result",
                "custom_tool_use_id": event.id,
                "content": [{"type": "text", "text": result}],
            }],
        )
    except anthropic.BadRequestError as error:
        print(f"Answer to {event.name} refused: {error.message}")
```

**Notes for reviewers.**

- All three event types can carry `ask`, so the branch covers all of them.
- With no operator present, the helper denies the call.
- I rejected a helper that approves every request. It would unblock the session, but `always_ask` would then behave as always allow.
- The `allow` branch is unchanged: it answers on arrival, and a 400 refusal is logged without stopping the loop.